A bakery's wholesale-order assistant is being moved from raw HTTP requests to the Python SDK. The old code chose a beta header before each request, and the developer wonders where that choice belongs in the new version.

It can be dropped. For Claude Managed Agents, the SDK sets the right header on each call: `dreaming-2026-04-21` for dream endpoints, `managed-agents-2026-04-01` for sessions and `agent-memory-2026-07-22` for memory stores. A dream, in research preview, is the job that reorganizes a memory store using past session transcripts. These two calls need different headers, yet neither names one:

```python
dream = client.beta.dreams.retrieve(dream.id)

session = client.beta.sessions.create(
    agent=agent_id,
    environment_id=environment_id,
    resources=[
        {"type": "memory_store", "memory_store_id": output_store_id},
    ],
)
```

Here `output_store_id` is the memory store that the completed dream produced.